**Q: Mythos on Claude Platform on AWS with a mid-thread effort drop. Supported?**

No. Neither Claude Mythos 5.2 nor Claude Mythos 5.1 is on the Claude Platform on AWS list for per-message effort, the beta that lets a `system` message with `output_config.effort` set a new level for later turns. The Messages API on Claude Platform on AWS supports it for eight models: Claude Fable 5.2, Claude Fable 5.1, Claude Opus 5.6, Claude Opus 5.5, Claude Opus 5, Claude Sonnet 5.6, Claude Sonnet 5.5 and Claude Haiku 5.5. Requests need the `mid-conversation-output-config-2026-07-01` beta header. For a Mythos model with this feature on AWS, Amazon Bedrock lists Claude Mythos 5.1 and Amazon Bedrock (`bedrock-runtime`) lists Claude Mythos 5.2. The Claude API supports both.